On Claude Code v2.1.288 and later, an installed mod may keep fetching over the network with `$.http.fetch` even though nonessential traffic is switched off. That holds for these code-running plugins whether the organization or a user installed them. Only built-in mods and requests carrying the session's Anthropic credentials are stopped. Earlier versions refused all mods' `$.http.fetch` requests under the same switch, the environment variable `CLAUDE_CODE_DISABLE_NONESSENTIAL_TRAFFIC`.